**Where should filtering happen? Three code-review setups for Claude Opus 4.8 compared**

Every automated reviewer decides somewhere which findings reach a human. The location matters with Claude Opus 4.8, because it might apply an instruction like "don't nitpick" or "be conservative" more faithfully than earlier models. It investigates as deeply as before but turns fewer of its investigations into reported findings, particularly for less severe bugs. Recall (the fraction of real bugs reported) can drop while precision (the fraction of reports that are correct) typically climbs.

| Setup | What to tell Claude Opus 4.8 |
|---|---|
| The harness has a later verification, deduplication, or ranking stage | Say explicitly that its job while finding bugs is coverage, not filtering. |
| There is no later stage, and you want broad reporting | Use a coverage-first prompt anyway. |
| There is one pass, and the model should filter for itself | Give a concrete reporting threshold. |

A coverage-first prompt asks for every issue, including uncertain and low-severity ones, each labeled with a confidence level and an estimated severity. Such a prompt can be used when no second step actually exists. Taking confidence filtering out of the finding step often helps, though, so the first row deserves consideration when you design a pipeline.

The third row needs the most careful wording. A qualitative term such as "important" does not say where the line falls. Describe the line in terms of consequences instead:

```text
report any bugs that could cause incorrect behavior, a test failure, or a misleading result; only omit nits like pure style or naming preferences.
```

That sentence names what must be reported and limits omissions to style and naming nits.